**Two agreements, two different Claude Haiku 5.5 rates**

*One of my prompts was 90,000 tokens and another was 120,000. On Claude Haiku 5.5 the second cost far more than the extra length explains. Bug?*

It isn't a bug. Claude Haiku 5.5 is priced by prompt length, and your two requests fall on opposite sides of the 100,000-token line.

| Prompt length | Input, per million tokens | Output, per million tokens |
| --- | --- | --- |
| At or under 100,000 tokens | $0.10 USD | $0.50 USD |
| Over 100,000 tokens | $0.50 USD | $2.50 USD |

The higher figures are called long-prompt prices. Your 120,000-token prompt was billed at them, for output as well as input, while the 90,000-token prompt got the lower rates. A prompt of exactly 100,000 tokens still pays the lower rates.